**How to write a checklist workflow for an Agent Skill that runs scripts**

When an Agent Skill performs a complex operation, write it as clear steps in sequence. Explicit steps keep Claude from skipping critical validation. For a particularly complex job, add a checklist that Claude copies into its response and ticks off as it goes, which lets both Claude and you see how far the work has progressed.

1. Open with an instruction to copy the checklist.
2. Put the items in a code block.
3. Give each step a bold heading and its instructions, with the exact command for every script.
4. Finish with a verification step that says where to go back to on failure.

A PDF form filling workflow shows all four parts:

````markdown
## PDF form filling workflow

Copy this checklist and check off items as you complete them:

```
Task Progress:
- [ ] Step 1: Analyze the form (run analyze_form.py)
- [ ] Step 2: Create field mapping (edit fields.json)
- [ ] Step 3: Validate mapping (run validate_fields.py)
- [ ] Step 4: Fill the form (run fill_form.py)
- [ ] Step 5: Verify output (run verify_output.py)
```

**Step 1: Analyze the form**

Run: `python scripts/analyze_form.py input.pdf`

This extracts form fields and their locations, saving to `fields.json`.

**Step 2: Create field mapping**

Edit `fields.json` to add values for each field.

**Step 3: Validate mapping**

Run: `python scripts/validate_fields.py fields.json`

Fix any validation errors before continuing.

**Step 4: Fill the form**

Run: `python scripts/fill_form.py input.pdf fields.json output.pdf`

**Step 5: Verify output**

Run: `python scripts/verify_output.py output.pdf`

If verification fails, return to Step 2.
````

This workflow checks its work twice. Step 3 validates the mapping before the form is filled, and Step 5 inspects the finished PDF. A failure at the final check sends Claude back to the field mapping in Step 2.